A language school's 36-second explainer needs several segments, since one Seedance segment caps at 15 seconds, and the director worries the presenter will sound different in each. The QuickDesign CLI skill, from the claude-plugins-community repository, keeps the voice consistent in its multi-segment Seedance 2.0 R2V workflow by reusing the first segment's audio.

Segment 1 is generated alone with native audio, and the skill stops there for the user's approval. Its audio is extracted, and segments 2 to N then run in parallel, each referencing that file:

```bash
ffmpeg -y -i seg1.mp4 -vn -acodec libmp3lame -q:a 2 seg1-audio.mp3

quickdesign video generate --provider seedance \
  --reference-image seg2.png --reference-audio seg1-audio.mp3 \
  --duration 12 --aspect-ratio 9:16 --resolution 1080p \
  -p '...' -o seg2.mp4 --wait &
```

Because `--reference-audio` locks segment 1's audio into every later segment, a wrong voice or mispronounced word there would spread to all of them.